An agent loop that trims or rewrites Claude's previous turn in the middle of tool use breaks a rule of the Messages API. A response's `content` is an array of blocks, and some of those blocks are needed again, unmodified, in the next request's `assistant` message. The blocks in question are `thinking` and `tool_use`. While tools are in use, an application returns them in the same form in which it received them, and then adds the next `user` message.